A consultancy has a tool that spends a long session researching an industry and then drafts a client report. It runs on Claude Opus 5.5, and the team is adopting Claude Opus 5.6. Partners care about report depth and page count, and ask what might need retuning.

The place to look on Claude Platform is "Prompting Claude Opus 5.6". It covers differences from Claude Opus 5.5 in five areas: effort, research and long agent tasks, progress updates, the detail and length of written work, and safeguard refusals.

The partners' question falls under the detail and length of written work. The investigation phase falls under research and long agent tasks, and any status messages shown to analysts fall under progress updates. The team reads the Opus 5.6 guide first, since it describes what to change in the prompt for that model, and then the general prompting techniques.